# Worked Example: A Company Name and Thin Signals in compose-outreach

Suppose a seller using the partner-built Common Room plugin, from Anthropic's knowledge-work-plugins repository, asks for outreach to a company without naming anyone. The plugin's compose-outreach skill directs Claude along this path.

**Choosing a person.** Claude retrieves what Common Room holds on the company: product activity and engagement, community activity, relationship history such as meetings and email opens, and third-party intent signals such as job postings, news and funding. With no person named, it selects the best contact by title, engagement and role. Opted-out contacts are excluded, so none of them can be researched, drafted for or enrolled here.

**Filling the gap.** In this example the signals are thin, which permits a web search; strong signals would have meant skipping it unless the seller asked for external hooks. Claude runs `"[company name]" funding OR acquisition OR launch OR announcement` over the last 30 days and `"[contact full name]" "[company name]"`. If one result is a product launch announced last week and another is a three-week-old article, the launch is preferred, because it is public, under two weeks old and signals change.

**Drafting.** Claude writes an email with a subject and a 3–5 sentence body, a call script with an opening, a value bridge tied to the launch and one low-friction ask, and a LinkedIn message under 300 characters with no pitch. Since this is cold outreach, the tone is more formal than it would be for an inbound or community signal.

**Preparing to send.** If the seller then asks to enroll, Claude checks for a Common Room contact ID, which enrollment requires. Had the contact come from web search or Prospector, Claude would first offer to save them with commonroom_create_object.